A team moving an overnight job to the Batch API and adding prompt caching needs two sets of numbers: the batch discount and the caching rates for the model it calls. For Claude Sonnet 5.5, batch requests are 50% off on input and output, but cache read pricing varies by model, so one model's figure cannot be carried over to another. The full list, with both batch discounts and caching rates, is the Pricing page at https://platform.claude.com/docs/en/about-claude/pricing.